Empty `thinking` blocks between tool calls, seen after switching to Claude Sonnet 5.6 on the Claude API, can be hidden progress updates, the notes the model writes as it moves from one call to the next. By default on this model, updates that run longer than a sentence or two arrive without their content. The control that reveals them is the thinking display value, which has to be set to show them.